**Claude apps gateway: proxy-only egress and the SSRF check**

Proxy-only egress in Claude apps gateway moves the server-side request forgery (SSRF) address check to your forward proxy. The gateway sends the proxy hostnames, and the proxy's allowlist must refuse the blocked destinations: link-local and cloud-metadata addresses, plus loopback and `0.0.0.0` by default. Connecting to the identity provider (IdP) by hostname has the same effect for the IdP requests the proxy carries, so the proxy must refuse the blocked destinations for those too.